A physician has been told to appear at a hearing before her state licensing board. She wants reading material that fits her circumstance and does not want to sort through pages about unrelated problems.

BoardWise, a plugin on the Claude marketplace for licensed professionals, addresses this by letting Claude surface curated resources for particular board situations. The listing gives five examples: complaints, CEU audits, consent agreements, hearing notices, and self-reports. It introduces them with the words "situations like," so they are examples and not a closed list. Her case matches one of them directly. After adding BoardWise to Claude, she can say that she received a hearing notice and ask for resources on it. What she gets is general educational information; the listing says that none of BoardWise's responses are legal advice.